**Use the full SHA when checking a commit**

To check a public GitHub marketplace repository at one exact commit, supply all 40 characters of the commit SHA. The Plugins API for Claude Enterprise takes it in the optional `ref` field of `validate_repository`, which accepts a branch name too, beside the mandatory `repository_url` (an `https://` URL on github.com). Python SDK example:

```python
client = anthropic.Anthropic()

report = client.organization.plugin_marketplaces.validate_repository(
    repository_url="https://github.com/example-org/claude-plugins",
    ref="9fceb02d0ae598e95dc970b74767f19372d61af8",
)
```

Without `ref`, or with `null`, the check falls on whichever branch synchronization would use, in most cases the default branch.